**The `replayed` marker: display versus block assembly**

`replayed: true` tells a streaming client that output is being sent a second time. It appears in Resumable Messages (Claude API beta, header `resumption-2026-10-08`), where a resuming request, one that carries a resumption token, streams the previously incomplete block again from its beginning. The marker affects two jobs differently. For the display, the client skips whatever it has already shown. For the block that it builds, the client uses every delta, including those marked as replayed, so filtering belongs in the display only.